**Prompt evaluation (course module)**

"Prompt evaluation" is the second module of the Claude Academy course "Building with the Claude API". An opening lesson shares the module's name. The lessons after it are A typical eval workflow, Generating test datasets, Running the eval, Model based grading, and Code based grading, where "eval" is short for evaluation. The "Quiz on prompt evaluation" comes last in the module.